**Does every cause have to end in a code change?** *Our client runs background compaction on Claude Fable 5.1 and we aren't using the on-demand compaction beta.*

No. A preserved-thinking migration report gives each cause of broken thinking one of two outcomes. When the edit can be rewritten so that nothing already sent changes (an append-only form), it becomes a numbered diff under "Changes".

Some shapes have no append-only form, and background compaction without the `compact-2026-09-04` beta is one. Those go under "Causes measured and decided", with what you measured, the cost of keeping the behavior, and the setting chosen. The Claude API settings are `"error"`, which fails the request, and `"drop_block"`, which loses the reasoning after the edit and keeps serving. Never use `"error"` in production while a measured but unfixed cause remains.